**What to check after changing effort in either direction**

Did the assistant stop consulting its retrieval tool and reply from what it already knows? On Claude Fable 5.1, that pattern goes with `low` effort, where search is triggered less frequently. Did a long report arrive slowly or run into the `max_tokens` limit? That outcome goes with `xhigh` and `max`, where extended thinking can come ahead of the writing and room has to be left for the deliverable. Both are effort-specific behaviors of Claude Fable 5.1.